Priya teaches pottery online and has hired a freelance developer to put live video classes inside her booking site, which runs on a popular JavaScript framework. The developer wants working starting code and does not want to read Zoom's whole documentation tree first.

The Zoom plugin, a partner-built Claude plugin in Anthropic's knowledge-work-plugins GitHub repository, covers this case. It helps plan, build and debug Zoom integrations. Its video-sdk skill includes a web reference titled "Framework Integrations", which collects official quickstarts and code patterns for using the Zoom Video SDK with popular frameworks such as Next.js. The file sits at `partner-built/zoom-plugin/skills/video-sdk/web/examples/framework-integrations.md`. For Next.js it covers the App Router and the Pages Router, each with server-side token generation and a client component, and it warns about server-side rendering problems.